# Which request form to use for List Telemetry Destination Workspaces

The call that lists a telemetry destination's workspaces has three forms, and the right one depends on where the organization reaches Claude. All three URLs end in `/v1/organizations/telemetry_destinations/{destination_id}/workspaces`. The only path parameter of the endpoint is `destination_id`, the destination's string ID (`tdst_...`), written as `$DESTINATION_ID` below. The host and the authentication are what differ.

**Choose the Claude API form when calling `api.anthropic.com`.** It authenticates with an API key as a bearer token. The `anthropic-version` header shown here is optional.

```bash
curl https://api.anthropic.com/v1/organizations/telemetry_destinations/$DESTINATION_ID/workspaces \
    -H 'anthropic-version: 2026-10-21' \
    -H "Authorization: Bearer $ANTHROPIC_API_KEY"
```

**Choose the AWS form on Claude Platform on AWS.** The host contains the AWS region, and curl signs the request with SigV4, the AWS request-signing scheme, using AWS credentials. The request also sends a session token and an `anthropic-workspace-id` header.

```bash
curl https://aws-external-anthropic.$AWS_REGION.api.aws/v1/organizations/telemetry_destinations/$DESTINATION_ID/workspaces \
    -H 'anthropic-version: 2026-10-21' \
    --aws-sigv4 "aws:amz:$AWS_REGION:aws-external-anthropic" \
    --user "$AWS_ACCESS_KEY_ID:$AWS_SECRET_ACCESS_KEY" \
    -H "x-amz-security-token: $AWS_SESSION_TOKEN" \
    -H "anthropic-workspace-id: $ANTHROPIC_AWS_WORKSPACE_ID"
```

**Choose the Google Cloud form on Google Cloud (Anthropic managed).** The host is `claude.googleapis.com`, the endpoint path sits behind a prefix that names the Google Cloud project, and the bearer token is an access token printed by gcloud.

```bash
curl https://claude.googleapis.com/v1/projects/$ANTHROPIC_GOOGLE_CLOUD_PROJECT/locations/global/claudeOrganization/invoke/v1/organizations/telemetry_destinations/$DESTINATION_ID/workspaces \
    -H 'anthropic-version: 2026-10-21' \
    -H "Authorization: Bearer $(gcloud auth application-default print-access-token)"
```

The Claude API form and the Google Cloud form both use an `Authorization: Bearer` header, with different tokens in it. The AWS form replaces that header with curl's `--aws-sigv4` and `--user` options.